Adaptive thinking is the thinking mode to use when a Claude API request also forces a tool call, because manual extended thinking allows only the `auto` and `none` values of `tool_choice`. Set as `thinking: {"type": "adaptive"}`, it accepts forced tool use on all but certain models, which Anthropic's documentation lists under "Forcing tool use". Acceptance does not bring reasoning ahead of the call. The forced call skips thinking, so the tool call is the first thing in the response and no `thinking` block appears.